A construction firm's project executive asks the legal department to add a line to a letter offering to take less if the owner pays this month. He suggests that a heading at the top will keep the offer from being used later.

The `/demand-draft` skill in the litigation-legal plugin of Anthropic's claude-for-legal repository handles this under the rule "No settlement discussion on the record unless intended." Suppose the intake flagged the letter as not carrying settlement-communication protection in the forum, meaning FRE 408 in federal court or the state equivalent. The draft then includes no offer to compromise, no "without prejudice" framing, and no language that could be characterized as a settlement communication.

The executive's heading would not solve the problem, according to the skill: protection attaches from conduct and context, and "labeling alone is not a cure." With that intake flag, the discount offer stays out of the draft.